# Comparison: How Five Claude Code Flags Take Their Values

Claude Code's CLI flags do not share one syntax for values. These five show the range.

```bash
claude --fallback-model sonnet,haiku
claude --mcp-config ./mcp.json
claude -p "Run the build" --environment ccpool_abc123 --metadata size=large
claude --from-pr 123
claude --ide
```

**Commas.** `--fallback-model` lists backup models separated by commas, and the order is the order in which they are tried. Fallback happens automatically when the primary model is overloaded or not available, for example because it was retired. For a chain that lasts across sessions, use the `fallbackModel` setting; the flag takes priority over it.

**Spaces.** `--mcp-config` loads MCP servers, and its entries are separated by spaces. Each entry is a JSON file or a JSON string.

**Repetition.** `--metadata` takes a `key=value` pair and can be passed more than once. Used with `--environment`, which creates a cloud session on a self-hosted environment, it labels the new session for the orchestrator's `--hook-label`. It requires v2.1.328 or later. Keep secrets out of the labels.

**A number or a URL.** `--from-pr` accepts a PR number, a GitHub or GitHub Enterprise PR URL, a GitLab merge request URL, or a Bitbucket pull request URL. It opens the session picker filtered to sessions linked to that pull request, and linking is automatic when Claude creates the pull request.

**The flag alone.** `claude --ide` connects to an IDE on startup, provided that exactly one valid IDE is available.